Devon set up Claude in Slack for his startup on the Team plan and entered a $300 cap, assuming that gave Claude $300 to work with. Claude still doesn't respond in any channel.

A Claude Tag spend limit is a cap on how much of the organization's usage balance Claude Tag can draw each billing period. Setting a limit doesn't fund that balance. On a Team plan, the usage balance has to be funded first, or Claude won't respond in channels regardless of the limit. Devon should check whether the balance is funded; his $300 figure only restricts how much of it Claude Tag can use in a billing period.

Spend limits live at `claude.ai/admin-settings/usage/claude-tag`. That's a different page from the main Claude Tag settings at `claude.ai/admin-settings/claude-tag`, so the usage page is where he goes to change the amount.